Six hundred megabytes of Claude requests need at least three asynchronous submissions, however few requests they contain, because each submission is capped at 256 MB. Likewise, 120,000 short prompts need at least two, since the count is capped at 100,000 requests. Code that splits a large job should track both numbers. These are the per-batch limits of the Message Batches API, served at `POST /v1/messages/batches`.